Claude arrived in the events team's Slack last week, and Priyanka, who coordinates conferences, has not yet asked it for anything. She can't picture what a sensible request looks like or what she would receive in return, so she keeps doing everything by hand.

What she needs is a set of examples for Claude Tag, the product that brings Claude into a Slack workspace. Claude Academy has a 9-minute tutorial called "Tasks to try with Claude Tag in your workspace". It is a catalog of tasks to hand to Claude Tag once it is in a workspace, a condition her team already meets. Each entry shows the prompt that starts the task and what comes back. Priyanka can pick an entry close to her own work, take its prompt as a model, and tag Claude in Slack with it.